The `outcome_evaluations` array in a Managed Agents session object, part of the beta Claude API, tracks evaluation state for each outcome. An outcome is a result the agent should work toward, and the array gains one entry for every `define_outcome` event sent to the session. Each entry has `type: "outcome_evaluation"`, an `outcome_id` generated by the server in the `outc_` format, a `description` of what the agent should produce, and an `iteration` number, counted from 0, for the revision cycle the outcome is currently on.